Data security in Section 10.9 of the clinical-trial-protocol skill, part of Anthropic's anthropics/healthcare repository, covers electronic systems and physical records. Data sit on secure, password-protected servers and are encrypted during storage and transmission. Access is role-based with unique user IDs. Audit trails are 21 CFR Part 11 compliant and log all data entries, modifications and deletions with user ID and timestamp. Regular automated backups and a disaster recovery plan are included. Physical source and regulatory documents are stored in locked cabinets that only authorized site personnel can access.